A woman who runs promotions for a small distribution business is tired of waiting on the outside developers her company pays, and she wonders whether someone without an engineering title has ever built the software themselves. One account of that is the Code with Claude session "13 years to 24 hours: How I used Claude to solve a problem I had no business solving." According to its description, the session tells how a marketing hire at a wholesale cigar company used Claude Code to out-ship his dev agency and become "the most effective engineer his company never hired." The description also says the session presents a four-part framework that anyone can borrow. For the promotions manager, it pairs one marketer's story with a method she could try herself.